A service's host can become allowed in a Slack channel's access bundle without anyone editing the bundle's domains directly. In Claude Tag, this happens when a channel manager, the Enterprise plan role for non-Owners who set up assigned channels, supplies a credential for the service: Claude allows the credential's host along with it. The role offers no other means of altering the domains or rules in that bundle, so the host allowance comes only through adding a credential.